`web_search` is the `name` given to the web search tool in Anthropic's streaming example for the Claude Messages API, which runs on Claude Opus 5.6. The full definition holds just two more fields, a `type` and `max_uses`:

```python
tools=[{"type": "web_search_20250305", "name": "web_search", "max_uses": 5}]
```

Neither `description` nor `input_schema` appears in it. Those two fields do appear in Anthropic's streaming tool use example, where the custom `get_weather` tool is defined by the developer.